# What the read block hides from sandboxed commands in Claude Desktop Code sessions

The Claude Desktop key `blockReadsOutsideWorkingDirectories` limits reads outside a Code session's working directories, which are the session's folder plus any roots listed in `allowedWorkspaceFolders`. It requires Claude Desktop 1.46388.1 or later and takes effect only in sessions that run Claude Code v2.1.257 or later. It hides files from shell commands only where the sandbox from `allowedWorkspaceFolders` or `allowedEgressHosts` is running.

Three kinds of location stay readable to sandboxed commands. System locations such as `/usr` remain open. The session's plugin and attachment folders remain open but become read-only. The user's git configuration files also stay readable: `~/.gitconfig`, plus the `config`, `ignore`, and `attributes` files under `~/.config/git`. These files can hold credentials of their own, such as a token in a remote URL.

Other files under the home folder that lie outside the working directories are hidden. That includes `~/.ssh`, stored git credentials, included git configuration files, signing keys, and the target of a symlinked git configuration file. A git operation that needs one of them fails until the user re-opens the path in their own Claude Code settings.

The block guards against content that steers Claude into the user's files. It doesn't guard against the user, who can re-open any path, up to the whole home folder. `sandbox.filesystem.allowRead` does this for shell commands, and `permissions.additionalDirectories` does it for both file tools and shell commands. A settings file tracked in a git repository can't re-open a path. Two Claude Code policy keys can also weaken the block.

Administrators shouldn't rely on this block, a `Read(…)` rule, or the sandbox alone. Files that must stay secret belong where the user's OS account can't read them.